"AI's impact and your discipline", a Claude Academy lesson in the teaching AI Fluency course, puts three key questions to educators. The first is "What gets automated in your field?" The second is "Where does human-AI partnership add the most value?" The third is "How do we prepare students to manage and remain accountable for AI systems in their future careers?" The lesson's takeaways call an understanding of all three crucial.